Queries left unanswered after a batch of workers get exactly one more chance in the math-proof plugin's `/math-proof:siege` skill. Fresh workers for them go out together in a single message, while queries already answered are left alone. Work from a cut-off worker is not discarded: an added prompt paragraph points the replacement to the unfinished `.partial.md` file. Afterwards the bookkeeping script's `answers` command, which reports finished answers, runs over every stem in the wave rather than only the relaunched ones. The skill calls this second attempt a re-run.